Delay, not omission, is what happens when a fault keeps an Access Transparency event's log position from reaching the Compliance API Activity Feed. The event is already in the transparency log (beta), because appending precedes serving for an enrolled organization whose log exists. The feed holds the event back until the fault is remediated. It then shows up on `GET /v1/compliance/activities` complete with its `transparency_log_leaf_index`.